Ingrid, a technical writer, built her own response style for Claude Code. From her tablet's browser she tried to switch a running session to it, but the list didn't include it, and typing its name got the same reply as a typo would.

Claude Code limits `/output-style` when the command comes from the mobile app or web via Remote Control, or arrives in a message relayed into the session. Such a turn may not come from the account owner, so only built-in styles are listed and selectable. A custom style name is treated like a nonexistent name. Whenever the command lists styles or doesn't recognize the name, it adds:

```text
Custom output styles can't be selected over Remote Control or from a relayed message. Select one in the session itself, or pick a built-in style here.
```

From her tablet, Ingrid can pick a built-in style:

```text
/output-style concise
```